The document-drafting skill belongs to the AI Lawyer plugin for Claude, and it drafts, revises and exports an agreement with AI Lawyer. It is intended for requests to draft or write an agreement, contract, NDA, lease or similar document. A request to change a clause in an agreement that has already been drafted also falls to this skill.